**Selecting text without dragging in fullscreen mode**

Elliot writes technical documentation on a laptop with a fussy trackpad. Selecting a long passage from Claude's reply means holding the pad down and sliding, and his finger usually slips halfway so that he has to begin again.

Claude Code's fullscreen mode offers a way that needs no dragging. Version 2.1.345 (December 10, 2026) added Shift-click selection: click where the text should start, then hold Shift and click where it should end. The text between the two clicks is selected.

Two conditions apply. The feature belongs to fullscreen mode, and it works in terminals that pass Shift-clicks to Claude Code. If Elliot's second click selects nothing, he should check whether his terminal passes Shift-clicks along, and run `claude --version` to confirm that he has 2.1.345 or later.